An administrator who would like assistance creating an AWS KMS key, granting Anthropic access to it, and using it with Claude Platform or Claude Enterprise can ask Claude Code for help. The feature being configured is customer-managed encryption keys (CMEK), and the request begins with `/claude-api`, followed by a plain description of the job:

```text
/claude-api help me configure a customer-managed encryption key with AWS KMS
```